`output_config.effort` affects Claude prompt caching in a model-specific way. Giving it a new value can invalidate cached message blocks, and on some models the tools and system caches too. Two exceptions invalidate nothing. Explicitly setting effort to the model's default is equivalent to omitting it. On models that support per-message effort, a change carried in a `role: "system"` message inside `messages` leaves the cached prefix intact.